No API response from Claude Managed Agents (beta) will show the secret value you supplied for a vault credential, so a stored key cannot be recovered by reading the credential. The rule covers the Go and C# fields `SecretValue`, `ClientSecret`, `RefreshToken`, `AccessToken` and `Token`, and the PHP and Java fields `secretValue`, `clientSecret`, `refreshToken`, `accessToken` and `token`. In Python these write-only fields are `secret_value`, `client_secret`, `refresh_token`, `access_token` and `token`.